A database administrator asked Claude Code to run a one-time data migration on a remote server through an SSH session in Claude Desktop. When she checks in, a card says `Lost connection to Claude Code on <host>`. Running the migration twice would duplicate thousands of rows.

The card means that Claude Desktop can't tell whether Claude Code's work on the remote machine is still in progress. For work that must not run twice, she first checks on the server itself whether the migration has finished. The check comes before any button, because Claude Code can repeat the work if she selects **Continue here anyway**.

While logged in to the server, she also avoids running `claude --resume` for that conversation, since the conversation's Claude Code process may still be running there. If this card keeps returning, she gets Desktop's logs.